After a successful lookup of a single credential vault in Claude Managed Agents (beta), the response body is one object describing that vault. A vault here means the store of credentials that agents draw on in their sessions. Code that handles the result of the Claude API call `GET /v1/vaults/{vault_id}` should therefore expect the return type `BetaManagedAgentsVault`.